**Reusing my Console runbook at a Claude Enterprise client**

*Step one has always been "get an `sk-ant-admin` key". This client wants analytics, RBAC groups and spend limits automated. Same step?*

Rewrite that step. A Claude Enterprise organization calls the Claude Enterprise Analytics API (`.analytics`), role-based access control groups and roles (`.rbac_groups`, `.rbac_roles`) and spend limits (`.spend_limits`), all under `client.beta.organization`, with a scoped key, not an `sk-ant-admin` key. The primary owner creates that key in claude.ai with scopes that match the endpoints, and custom-role reads use `read:members`. The one case where an admin credential works is an early-access preview, which lets some Console organizations set, read, list and delete spend limits on their organization and workspaces. It doesn't apply to an Enterprise client.